**Q: As I understand it, sec-default still lets my own mod look at settings, and mainly restricts the other settings operations. Have I got that right?**

You have. In Claude Code, where the built-in sec-default mod is seated to keep an organization's controls out of reach of installed plugins, a person's mod reads settings with `$.settings.read`. Any other settings event that a plugin raises passes only when a person caused it. Separately, sec-default refuses a person's mod that writes, removes, moves or replaces a settings file, or that runs a process naming one, with exceptions for an allowed command under way and for the user file under `allowModsToWriteUserSettings`.